Claude Console organizations replace their IP allowlist through the Admin API (beta) with an access token. Reading accepts more credentials: an access token with the `org:admin` scope, a Console Admin API key, or a personal or service account key. That last kind must not be scoped to a workspace, and its linked account must have the admin role. The Anthropic SDK and the `ant` CLI read a token from `ANTHROPIC_AUTH_TOKEN` and a key from `ANTHROPIC_API_KEY`. With both set they send the key, so `ANTHROPIC_API_KEY` has to be unset for the token to be used.